# Worked example: updating a Claude Code project setup for version 2.1.83

A developer maintains a repository with one custom agent, a direnv configuration and notes on background tasks. Claude Code 2.1.83 (March 25, 2026) touched each of these, and the developer worked through them in order.

**The agent's first turn.** Every session with the agent began with the same typed request. Version 2.1.83 let agents declare `initialPrompt` in frontmatter, the metadata block at the top of the agent's file, to submit a first turn automatically. The developer added one line to the existing frontmatter:

```yaml
initialPrompt: Run the test suite and list the failures
```

**The environment.** The project's variables differed by directory. The release added two hook events for reactive environment management, `CwdChanged` and `FileChanged`, and named direnv as an example use. A hook runs when its event fires, so the developer attached the environment refresh to these two events.

**Background output.** The agent's instructions told Claude to collect results with the `TaskOutput` tool. That tool was deprecated in 2.1.83 in favor of using `Read` on the background task's output file path, and the developer rewrote the instruction to match.

**The memory index.** `MEMORY.md`, the index for Claude Code's memory, held 120 long lines and totaled 30KB. It was under the 200-line limit, but 2.1.83 made the index truncate at 25KB as well as at 200 lines. The developer shortened the entries until the file was within both limits.